Devon runs a scheduling service where people can type any email address at sign-up, and some never confirm it. He wants customers' staff signed in from Claude automatically, and his first draft simply matches accounts by address. The feature is Enterprise Managed Auth, available on Claude Team and Enterprise plans, and it has a rule for this situation.

An identity assertion, the signed JWT that Claude presents to Devon's authorization server, is issued either by the customer's identity provider or by Claude. For a Claude-issued assertion, the server must refuse when two things hold together: Devon's service hasn't verified the address, and the address is on a domain that the customer's workspace hasn't verified. Before launch, he creates an unconfirmed test address on an unverified domain and confirms that the assertion is refused.